**Handling a terminated Managed Agents session in Go**

*My loop already exits on idle. Is there another status I should stop on when streaming a Claude Managed Agents session?*

Add a case for `anthropic.BetaManagedAgentsSessionStatusTerminatedEvent`. When this event comes through a stream opened with the Go SDK's beta method `client.Beta.Sessions.Events.StreamEvents`, exit the event loop. Unlike the idle case, which first inspects the stop reason, the terminated case breaks with no further condition.

```go
events:
for stream.Next() {
    switch event := stream.Current().AsAny().(type) {
    case anthropic.BetaManagedAgentsSessionStatusIdleEvent:
        if event.StopReason.Type != "requires_action" {
            break events
        }
    case anthropic.BetaManagedAgentsSessionStatusTerminatedEvent:
        break events
    }
}
if err := stream.Err(); err != nil {
    panic(err)
}
```

That gives the loop two status-based exits: a terminated session, and an idle one that isn't waiting on you.